An in-house lawyer at a logistics firm has a forty-page contract from an AI tool vendor and wonders which clause deserves her attention first. A colleague tells her not to worry because the vendor has a good reputation.

The `vendor-ai-review` skill, part of the `ai-governance-legal` plugin in Anthropic's claude-for-legal GitHub repository, points to the training-on-data clause, which governs whether the vendor can use her company's inputs to train its models. The skill calls it "the one most people miss" and says it is almost always the most important term for any company with confidential or sensitive data. It also rejects the colleague's reasoning: the vendor's position must be confirmed in writing, not assumed from reputation or prior experience. She can run the review on the agreement itself:

```
/ai-governance-legal:vendor-ai-review openai-enterprise-agreement.pdf
```

The result is a draft for attorney review.